The NIH/FDA clinical trial protocol template in Anthropic's clinical-trial-protocol skill treats stopping the study intervention and leaving the study as different events. Under its Section 7, participants may discontinue the intervention yet remain in the study for follow-up, especially for safety and efficacy endpoints where applicable. Authors are told to consider requiring separate documentation for intervention discontinuation and for participant discontinuation/withdrawal. A dedicated Case Report Form (CRF) page should capture the date and the specific underlying reason.